An admin credential for a Claude Console organization stays on disk even after the `ant` CLI has been switched back to the earlier active profile. Whether to keep it depends on your next admin session. When that session won't use it, have its tokens revoked on the server and the stored credential deleted. One logout command handles both, given the name of the profile from the `org:admin` sign-in, `admin` in this example:

```bash
ant auth logout --profile admin
```